Five checks turn a table of alternative-investment positions into something an advisor can act on before a review: whether cash covers upcoming capital calls, how the alternatives percentage compares with the IPS (investment policy statement) target, whether the book is concentrated, which fund dominates unfunded commitment, and whether as-of dates are stale. Raising them is called the point of the brief rather than the data above them. They make up Step 4, Flags, of alts-brief, a skill in Anthropic's Claude for Financial Advisors plugin.